A real-estate listings company calls the Claude Messages API to write property descriptions and also runs Claude Managed Agents for market research. An engineer builds one capacity dashboard, pulls the organization's ceilings into it, and finds nothing about the agents.

The gap is expected. The dashboard calls `/v1/organizations/rate_limits`, the organization endpoint of the Rate Limits API in the Claude Admin API. That endpoint returns the limits applied at the organization level for the Messages API and its supporting resources. Other products, Claude Managed Agents among them, are left out of the response.

So the endpoint suits the property-description side of the dashboard: it lists model groups along with groups for the Message Batches API and the web search tool. The engineer labels the panel accordingly and doesn't treat it as covering Claude Managed Agents.